A research coordinator oversees several agents that work on long literature surveys. He suspects that they keep making the same errors independently, but each agent sees only its own work, and their accumulated notes are getting cluttered.

Anthropic describes dreaming, a scheduled process in Claude Managed Agents that reviews sessions and memory stores, as suited to this. According to Anthropic, dreaming surfaces patterns that a single agent can't see on its own. It names three kinds: recurring mistakes, workflows that agents converge on, and preferences shared across a team. Dreaming also restructures memory so it stays high-signal as it evolves, which speaks to the clutter. Anthropic says this is especially useful for long-running work and for multiagent orchestration, where a lead agent delegates pieces of a job to specialists. Dreaming launched as a research preview on May 19, 2026, with access by request.